A graduate student in public policy asks why no single national fix exists when so many American schools face the same troubles. Anthropic's case study on Panorama, an education company using Claude in Amazon Bedrock, offers an explanation rooted in structure. It states that 14,400 districts operate independently, which means there is no centralized approach to addressing these widespread educational challenges. A second obstacle sits inside the districts themselves: critical student data lives in numerous disconnected systems. The case study says this fragmentation creates barriers to identifying struggling students and to providing timely support. Panorama's response is to integrate data from those disconnected school systems into unified student profiles.